**Where do I pass a beta name for a Files API feature?**

*Need a Claude Files API feature that's still in beta. Java SDK. Where does the beta go?*

Call the beta namespace, `client.beta().files()`, and supply the feature's beta with `.addBeta()`. Every Anthropic SDK follows those two steps for Files features in beta: switch from the stable namespace to the beta one, then name the beta for the feature you want. Only the spelling varies:

- Python, TypeScript and Ruby: `betas`, on `client.beta.files`
- PHP: `betas`, on `$client->beta->files`
- C# and Go: `Betas`, on `client.Beta.Files`
- Java: `.addBeta()`, on `client.beta().files()`
- Rust: `.add_beta()`, on `client.beta().files()`

One such feature is `scope_id`, which works under a Managed Agents beta header and narrows a file list to a single session.